With **Send file content** switched off, an Inference hooks AI security server gets an explanation in place of the uploaded file:

```json
{"type": "not_sent", "reason": "not_enabled"}
```

That object is `file.content`, which every file frame includes. The outcome of Anthropic's search for labels is likewise never omitted. It can be `"type": "found"` with a `labels` list whose `mip` entries (Microsoft Purview Information Protection labels) have `label_id` and `entra_tenant_id`. That outcome is `file.sensitivity_labels`. File frames belong to file checks, a beta for Claude Enterprise organizations with **Check files** on.